**Briefing: the LunarCrush plugin in the Claude marketplace**

LunarCrush is a plugin listed in the Claude marketplace on claude.com. Its listing sums up the purpose in one line: "Add real-time social media data to your searches." A user installs it by following the listing's "Add to Claude" link, which opens in a new tab.

*What it covers.* According to the listing, the plugin gives access to comprehensive social analytics and market intelligence through LunarCrush's AI-data platform. The listing names four kinds of subject:

- companies
- brands
- stocks
- cryptocurrencies

Two of these are tradable assets, stocks and cryptocurrencies, and two are organizations or the names they trade under, companies and brands.

*What it delivers.* The listing also describes four kinds of data that the plugin streams directly into AI workflows:

- real-time social metrics
- sentiment analysis, meaning an assessment of the attitude expressed in text
- trending topics
- market data

The two lists answer different questions. The first says which subjects LunarCrush covers, and the second says what sort of information arrives about them. Social data and market data appear together in both descriptions: the listing pairs "social analytics" with "market intelligence" when it describes access, and it places "market data" beside social metrics, sentiment and trends when it describes streaming. These descriptions of coverage and delivery are the listing's own claims about the LunarCrush plugin.